A law student preparing her first pull request uses an editor that indents with four spaces, and the table she added has ragged columns. She wants to know what to tidy before submitting.

The `anthropics/claude-for-legal` repository lists its formatting conventions in `CLAUDE.md`. All JSON and `.mcp.json` files use 2-space indentation, so her four-space JSON needs reindenting. Every text file ends with a final newline, and trailing whitespace is not allowed.

Her table can stay ragged. Pipe-aligned columns in Markdown tables, where the `|` characters line up vertically, are described as nice but not required. The firm requirement is a consistent column count, so she should confirm that each row has as many cells as the header.